**PaperOffice: a headless document system for Claude**

PaperOffice is a plugin listed in the Claude marketplace at claude.com/marketplace/plugins/paperoffice. It calls itself "the headless DMS for Claude", where DMS stands for document management system, and its listing opens with the line "Built for companies. Ready for AI agents." Through the plugin, Claude can search, read, extract, approve, send for signing and archive documents. It does this work in the user's own PaperOffice account and under the user's permissions.

The working model is access in place. A user connects their company account, and Claude then handles the business documents kept there: invoices, contracts, delivery notes, HR files, scans and phone photos. Nothing has to be uploaded into the chat, because the documents stay in PaperOffice while Claude works on them.

PaperOffice sums up the split of responsibilities in two sentences: "Claude provides the intelligence. PaperOffice provides the document infrastructure behind it." The connection between the two sides is a set of tools, which PaperOffice counts at more than 300 and describes as a complete documents operations layer.

Since the files remain on the PaperOffice side, their storage location is a PaperOffice matter. The company names two options. Documents are kept either in PaperOffice's own EU data center or on the customer's own NAS (network-attached storage) or server, an option it labels BYOS. PaperOffice also states that it holds ISO 27001 and SOC 2 Type II.